Nine models accept `"updates"` in the `display` field of the `thinking` setting: Claude Fable 5, Fable 5.1, Fable 5.2, Mythos 5.1, Mythos 5.2, Opus 5.5, Opus 5.6, Sonnet 5.6 and Sonnet 5.5 (with adaptive thinking). Acceptance depends on sending `thinking-display-updates-2026-08-18` in the form the platform expects; otherwise the value is refused as unknown. Microsoft Foundry, Vertex AI, Amazon Bedrock, Claude Platform on AWS and the Claude API each list this option, `thinking.display: "updates"`, as beta.